**The `failed` CMEK region status**

`failed` is a region status for the `cmek` (customer-managed encryption key) control in Google-managed project data controls, a Claude API beta for Claude on Google Cloud's Agent Platform. It means the region stopped retrying validation before the configured key passed. The status's `error` string says why the region cannot use that key. To restart validation, send the region a key again; it can be the same key.